# Subagents and workflows compared in Claude Managed Agents

The beta Agents API of Claude Managed Agents has two multiagent settings that look alike and grant different abilities.

**What each one permits.** The subagents setting, `BetaManagedAgentsMultiagentSubagentsParams`, answers whether the agent can spawn session threads. The workflows setting, `BetaManagedAgentsMultiagentWorkflowsParams`, answers whether the agent can start workflow runs. Both are switched by `type`: the value `"enabled"` grants the ability, and `"disabled"` withholds it.

**What gets run.** Under subagents, the unit is the session thread, and each thread runs a single agent that is either predefined or inline. Under workflows, the unit is the run, and each run follows a plan. The plan is a program written by the agent, and it can use both predefined and inline agents.

**How the two kinds of agent arise.** In both settings, a predefined agent is a saved agent listed in that setting's `predefined_agents`. Inline agents are never saved, but they are defined at different points. For a session thread, the agent defines the inline agent when it spawns the thread. For a workflow run, the plan defines its inline agents itself.

**What they do not share.** The lists `subagents.predefined_agents` and `workflows.predefined_agents` are separate. Placing a saved agent in the subagents list makes it available to spawn as a session thread, but does not add it to the list that plans draw on. The reverse also holds: an agent listed for workflows is not thereby listed for subagents. A saved agent that should serve as a predefined agent in both roles has to appear in both lists.